**Children of the `claude_code.tool` span**

The `claude_code.tool` span represents a tool call in Claude Code's beta OpenTelemetry traces, and it has two child spans of its own. `claude_code.tool.blocked_on_user` covers the time spent waiting on a permission decision. `claude_code.tool.execution` covers the execution itself. The tool span sits below `claude_code.interaction`, the root span that a user prompt opens when it starts a turn.